**Q: Hey all! My UI streams Claude's replies. Could it show what Claude was reasoning about first, and the final reply afterward?**

Yes. An application can stream a summary of Claude's thinking, which is the reasoning Claude does before answering. You show the summary as it arrives and then show the answer.

Responses leave out the thinking text by default, so ask for the summary in your Messages API request. In Python SDK syntax, the argument is:

```python
thinking={"type": "adaptive", "display": "summarized"}
```

The cost is the same with or without the summary.

Timing depends on the model: on Claude Opus 5.6 and Claude Sonnet 5.6, the summary arrives after the reasoning ends. To display a short status line while Claude is still thinking, use thinking titles, which aren't HIPAA eligible.